**Q: So my Elasticsearch anomaly job gave something a really high score and honestly I have no idea why. Is there anything in the Elastic plugin for Claude that can walk me through it?**

There is a skill for that question, called `elasticsearch-anomaly-detection-explainer`. Within the Elastic plugin for Claude, it explains three things about Elasticsearch ML anomaly detection: the scores, the behavior of the model, and how to interpret results. It is meant for moments when a user asks why a score is high or low, how the model learns, or what the numbers mean. Its purpose is explanation. Creating and managing the anomaly detection jobs is handled by the similarly named `elasticsearch-anomaly-detection` skill.